**We're moving our Claude Managed Agents sessions to a self-hosted environment. Does attaching a memory store change, and can I keep my file and GitHub repo entries next to it?**

Attaching works the same way as for cloud sessions: put the store in `resources[]` when creating the session. The other entries can't come along, because `memory_store` is the only resource type that self-hosted environments accept, which rules out `file` and `github_repository`. In Python, with `environment` being your `self_hosted` environment:

```python
session = client.beta.sessions.create(
    agent=agent.id,
    environment_id=environment.id,
    resources=[{"type": "memory_store", "memory_store_id": store.id}],
)
```

Memory stores are in public beta. They are not available on self-hosted environments on Claude Platform on AWS or Claude Models on Google Cloud (Anthropic managed).